Safety evaluations and deployment decisions are a different kind of information from a model's token limits or prices. A developer may already know that Claude Fable 5.1 has a 1M-token context window and costs $10 per million input tokens, and that Claude Mythos 5.1 shares those specifications and that pricing. For the safety evaluations of either model, and for the decisions about deploying it, the place to read is the Claude Fable 5.1 and Claude Mythos 5.1 system card: https://www.anthropic.com/claude-fable-5-1-mythos-5-1-system-card.